**The Seat tier dropdown in Claude for Government**

The **Seat tier** dropdown on a user's card in Claude for Government moves that user onto another seat tier, the setting that controls their model access and usage, or returns them to **Unassigned**. A user who is Unassigned loses model access yet retains their account and whatever admin access they had. One restriction applies to Owners: they cannot change the seat tier of a Primary Owner.